**Q: MCP resources only return text, right? I've got JSON to serve, and a few binary files too.**

They aren't limited to text. A resource on a Model Context Protocol (MCP) server is a read-only endpoint, and it can return any type of data, including strings, JSON and binary files. You set a `mime_type` on each resource, which gives the client a hint about what kind of data is coming back.

Here is a resource in the MCP Python SDK that returns JSON:

```python
@mcp.resource(
    "docs://documents",
    mime_type="application/json"
)
def list_docs() -> list[str]:
    return list(docs.keys())
```

In this example `docs` is a mapping of document IDs to contents. A resource that returns plain text would use `mime_type="text/plain"` instead.